A nightly job tidies the workspace of a report-building agent. One morning the transcript shows the line "Permission to use bash has been denied.", followed by more agent activity. The developer wonders whether the run crashed and whether the command can be forced through.

The agent uses the `auto` permission policy of Claude Managed Agents, under which the server evaluates each tool call. When it evaluates a call as high-risk, the tool does not run. The agent gets an error tool result with `is_error: true` and the text `Permission to use {tool_name} has been denied.`, with the tool's name filled in.

Nothing crashed: the session keeps running after such a denial, which explains the later activity. Forcing the call is not possible, since the client cannot override the denial, and a `user.tool_confirmation` sent for that event is rejected with a 400.